Calling an endpoint that the Claude API does not recognize fails, and so does requesting a model that the API cannot find or that your organization has no access to. All of these cases lead to one result, HTTP 404 with the error type `not_found_error`. When it appears, check the endpoint, the model ID and your organization's access to that model. Retrying is not appropriate for this status.